A client-side tool on the Claude API, such as a function the developer defines or the Anthropic-schema `bash` and `text_editor` tools, runs inside the developer's application. Calling one brings no special charge: the request is priced the same way as any other Claude API request, on its input and output tokens. Server-side tools, which run on Anthropic's infrastructure, follow a different rule and can incur additional charges based on their specific usage. Web search is one case, with a charge for each search performed.